A theatre's lighting programmer has an agent operate a cue-editing application on a 2560x1460 virtual display. His size check only confirms that each capture stays under 3.75 million pixels, and at 3,737,600 pixels it passes. The image is still too large.

For Claude's computer use tool, the limits on Claude Opus 4.7 and later models, which include every model supporting `computer_toolset_20260801`, are 2,576 pixels on the long edge and 4,784 visual tokens. Visual tokens are counted as `⌈width / 28⌉ × ⌈height / 28⌉`, and 3.75 megapixels is only an approximation of that cap. His capture works out to 92 × 53 = 4,876, which is over.

On these high-resolution-tier models, screenshots should be sized against the visual-token count and not a pixel total. A 1920x1080 display gives 69 × 39 = 2,691 tokens and also stays within the resolution advised for performance.